**Q: MCP server is public and listening on 8443. Claude custom connector fails. Why?**

The port is the problem. A custom connector's remote MCP (Model Context Protocol) server must be reachable on the standard HTTPS port, 443, and Claude can't connect to a URL that specifies any other port. An address like this won't work:

```
https://example.com:8443/mcp
```

Make the server reachable on port 443, then give Claude a URL that names no other port:

```
https://example.com/mcp
```

Being on the public internet and using the right port are separate requirements. Your server also has to be reachable from Anthropic's IP ranges, unless your organization connects it through an MCP tunnel, because Claude connects from Anthropic's cloud infrastructure.